**Q: I've written plenty of shell scripts, so I figured any non-zero exit from a Claude Code hook blocks the action. Correct?**

Not quite. Only exit code `2` counts as a blocking error. The hook-development skill in Anthropic's plugin-dev toolkit defines three cases for a hook's exit code:

- `0` means success, and stdout is shown in the transcript.
- `2` means a blocking error, and stderr is fed back to Claude.
- Any other code is a non-blocking error.

A script that exits with `1` therefore reports a non-blocking error. To block, write the explanation to stderr and exit with `2`, as the skill's validation examples do:

```bash
echo '{"decision": "deny", "reason": "Sensitive file"}' >&2
exit 2
```